The 3-statement-model skill, part of Anthropic's model-builder plugin in anthropics/financial-services, gives Claude five golden rules for entering data into a financial model template. Edit only input cells, and never overwrite a formula unless intentionally replacing it. When copying data, use Paste Values (Ctrl+Shift+V). Verify whether the template uses thousands, millions or actual values before entering numbers. Follow the template's existing sign convention, such as expenses shown as positive or negative. If the template uses iterative calculations, make sure Enable Iterative Calculation is turned on.